**Threshold and on-demand compaction: which model summarizes**

Threshold compaction in the Claude API writes its summary with the model named in the request. On-demand compaction (beta `compact-2026-09-04`, on certain models and platforms) lets the compaction request name another supported model. That choice affects preserved thinking, the check that binds thinking blocks to their conversation on models such as Claude Opus 5.5 and Claude Fable 5.1. Thinking in the kept turns stays valid only if every compaction request since that thinking was produced ran on a model with preserved thinking.